**Q: Our harness supposedly gives each eval case its own environment. Do I need to confirm that during a long tuning run on a Claude app?**

Yes, and from run artifacts rather than by assumption. Execution semantics such as environment reuse, batching and defaults can change partway through if the serving platform or harness shifts under you. Once that happens, rounds of your hill-climbing loop stop being comparable, since a score difference may come from the platform instead of your edit. Two habits guard against this. Pin the runner and its dependencies for the entire loop, and check the artifacts of each run for the semantics you depend on, with one environment per case being a typical example.